A pet supplies retailer needs its support agent to answer "where is my order?" The first prototype gave the agent a shell and the order API key so that it could make the request itself.

Claude Managed Agents (beta) offers a safer shape: a custom tool, which the agent calls and your application runs. The application keeps the API key, so the agent needs neither `bash` nor a credential. Declare it in `tools`, here in Python:

```python
tool = {
    "type": "custom",
    "name": "lookup_order",
    "description": "Look up one order by its ID. Returns the status, the items, and the delivery date.",
    "input_schema": {
        "type": "object",
        "properties": {
            "order_id": {
                "type": "string",
                "description": "The order ID from the ticket",
            },
        },
        "required": ["order_id"],
    },
}
```

Your code should validate every call's input, for example by confirming that the order belongs to the ticket's sender, and limit what the tool can touch. With no policy set, the tool stays on the default `always_allow`. That is acceptable here because `lookup_order` only reads and the application checks its calls.